Felix has been emailing staff at a weather-modeling institute, asking them not to update Claude Desktop until he has refreshed the programs preinstalled on the SSH hosts. Some update anyway and then can't reach their Linux servers.

The key `disableAutoUpdates` replaces the emails. Felix sets it to `true` and distributes new Claude Desktop releases himself. Two placement rules apply:

* Every other app-behavior key that the devices use, such as a proxy key or `claudeCodeProcessWrapperEnabled`, goes in the same profile or policy.
* If the institute uses a bootstrap server or the Enterprise Admin Console, `disableAutoUpdates` is set there too.

The hold has a cost. Claude Desktop fetches no updates, security fixes included, until Felix distributes them. Each user should also restart the app once after the hold arrives, since an already downloaded update can still install. Updates from apt and the Microsoft Store need separate holds.